On the first morning of a pilot, nobody at a transit authority can get into Claude for Government, including Priya, who is the tenant administrator. She starts hunting for a switch on her side that would turn logins on.

No such switch exists for two situations. Sign-in is disabled for everyone while Anthropic is still finishing the initial setup of the tenant, and it is also disabled for everyone if Anthropic has deactivated the tenant. In both cases Anthropic is the only party that can change it. There is a simple sign that tells Priya when the first situation has passed: once a tenant administrator is able to sign in, the initial setup is finished. If her tenant is in either state, the fix has to come from Anthropic.